**Q: So I got a click from the Claude beta Messages API's computer toolset with no position in it, and I'm not sure what to do. Where is it supposed to land? And which button does each click action use?**

A click whose `coordinate` is omitted happens at the current cursor position. When a coordinate is specified, the click happens at that (x, y) pixel position. The rule is the same for `left_click`, `right_click`, `middle_click` and `double_click`.

As for buttons, `left_click` clicks the left mouse button, `right_click` the right one and `middle_click` the middle one. `double_click` double-clicks the left button. The block's `name` field tells you which action was called, and the matching input types include `BetaComputerRightClickInput` and `BetaComputerDoubleClickInput`.